**Timeline of a rollup rule candidate in the tres-rollup-rules skill**

The `tres-rollup-rules` skill, in the TRES Finance plugin for Claude Code, moves each candidate rollup rule (a rule that merges repetitive sub-transactions into one entry per interval) through a fixed sequence.

**Step 2, analysis.** Claude is told to reason about coverage, an optional discriminating filter, interval, existing rules and overlap, and to note why each combination was chosen. Any (account, assetKey, direction) tuple that an Active or Pending rule already covers is skipped. A low current match count is not taken as proof that an existing rule is idle, since a running rule has already rolled up its pool.

**Step 2.5, the mandatory gate.** One Skill tool call to `tres-rollup-review`, with no arguments, brings the review checks into Claude's own context rather than launching a separate agent. Candidates matching 0 sub-transactions are dropped. Inverted dates, min above max, an identifier on the wrong direction, mutually exclusive prefixes and a bad cutoffTime are fixed. Dropped candidates and those with unresolved fixes stop here.

**Naming.** When the organization's rule names show no clear pattern, a proposed rule is named `<wallet name> - <asset symbol> - <direction> <fees label>` with ` (<interval>)` appended. The label is `fees` for `fees: ONLY`, `include fees` for `fees: INCLUDE` and `exclude fees` for `fees: EXCLUDE`, giving names like `EVM Exec Wallet 1 - ETH - outflow fees (monthly)`.

**Step 3, presentation.** The proposals go into a standalone file such as `rollup-rules-proposal.html` in the working directory, filled in from `references/proposal-html-template.html` without regenerating its CSS or layout, and the user receives the path.